Every Monday, the head of a small compliance team at an insurer has to decide what her two lawyers tackle first. She wants to see which unresolved policy mismatches have been waiting longest and which matter most, and she has nothing to close or sign off today.

Running the `/gaps` skill with no argument gives her that view. The skill belongs to the Regulatory Counsel plugin (regulatory-legal) in Anthropic's claude-for-legal GitHub repository.

```
/gaps
```

When neither `--close` nor `--accept` is given, the skill tells Claude to report the open gaps by age and materiality. An open gap is one that has been flagged and not yet closed. Materiality is something the plugin learns from its user: its first-run interview, `/regulatory-legal:cold-start-interview`, asks what "material" means to them. The report is a draft for attorney review.